**CLAUDE_CODE_IDLE_COMPACT_MIN_TOKENS**

`CLAUDE_CODE_IDLE_COMPACT_MIN_TOKENS` is a Claude Code variable that moves the minimum conversation size for idle compaction. Idle compaction is the terminal feature that summarizes a long conversation after about 54 minutes of inactivity, just before the one-hour prompt cache expiry. The minimum size is 200K tokens unless this variable changes it.

```
CLAUDE_CODE_IDLE_COMPACT_MIN_TOKENS
```

The variable needs Claude Code 2.1.290 or later.